The `update` skill in Anthropic's productivity plugin (anthropics/knowledge-work-plugins) has a step named "Capture Enrichment," based on the observation that tasks often contain richer context than memory. Claude extracts four kinds of detail. Links from tasks are added to project or people files. Status changes such as "launch done" update the project's status and demote it from CLAUDE.md. Relationships, as in "Todd's sign-off on Maya's proposal", are cross-referenced between people. Deadlines are added to project files.